**Which hosts can Claude's analysis commands reach in Chat on 3P?**

When Claude analyzes an attached file by running commands during a Chat conversation in Claude Desktop on third-party (3P), version 2.42304.0 or later, those commands run in the advanced file analysis sandbox and connect only to hosts an admin has allowed. If the admin has allowed none, ordinary commands get no host at all, although a plugin's own command-line tool keeps access to whatever hosts that plugin declares. The setting that holds the permitted hosts is `allowedEgressHosts`.